A game developer wrote a Stop hook, a hook that can block Claude Code's turn from ending, to keep Claude working until his whole test suite passes. On a large refactor the turn ended with tests still red, even though the hook kept objecting.

He hit a limit. Claude Code lets a Stop or SubagentStop hook block the end of a turn only a set number of consecutive times, 8 by default, and then overrides the hook and ends the turn anyway. The variable `CLAUDE_CODE_STOP_HOOK_BLOCK_CAP` changes that maximum. Raising it is appropriate when a hook legitimately needs more iterations to resolve, as his does:

```json
{
  "env": {
    "CLAUDE_CODE_STOP_HOOK_BLOCK_CAP": "20"
  }
}
```

He saves this in `~/.claude/settings.json`. A value of `0` would disable the cap completely.